**Choosing a Sponsor for an MCP Proposal Under SEP-3398**

SEP-3398, accepted on 2026-10-14, has each Model Context Protocol (MCP) proposal, called an SEP, sponsored by either a Working Group (WG) or the Core Maintainer (CM) group. This guide compares the two paths.

**Seek Working Group sponsorship when an established WG covers the topic.** This path adds a group approval stage. WG review brings domain feedback and prototypes into the proposal before it takes up time on the Core Maintainers' agenda.

**Seek Core Maintainer group sponsorship when the proposal:**

- changes a process,
- spans several groups, or
- addresses a topic that has no established WG.

A proposal on this path may go directly to upstream submission. Relevant WGs are still consulted, which preserves domain feedback.

**What the choice does not change**

- Review and acceptance requirements are identical on both paths.
- Both paths use the seasonal CM review window.
- The named sponsor remains accountable for the SEP's status and implementation duties.
- Priorities and deferrals are visible in the public SEP review queue.

**Timing**

Core Maintainer sponsorship gives no exemption from the review window, and neither does the type of SEP. One window applies to every type because that simplifies scheduling. The acknowledged cost is that a process or extension proposal that becomes ready while the window is closed can be delayed. Authors can use the wait: WG development continues throughout the year, and optional pre-review helps prepare the proposal for the next window.